A multi-billion-dollar sweep across broker-dealers and registered investment advisers is cited by the July 2026 compliance checklist in Anthropic's Claude for Financial Advisors plugin when it names a major SEC enforcement focus. The conduct at issue is doing business over WhatsApp, personal email or personal text where the firm's archive does not capture the messages. The checklist requires approved, archived channels for all business communications and calls the uncaptured kind off-channel communications.